Before wiring Claude's ceilings into a monitoring chart, a developer at a parking-reservation app needs to define a data class for one record.

In the Rate Limits API, each entry from `/v1/organizations/rate_limits` describes one rate limit group. Here is the entry for the Message Batches API:

```json
{
  "id": "rlt_01EyY8kq14eviKJPgepbgBH4",
  "type": "rate_limit",
  "group": { "type": "batch", "id": "rlg_01Wn3pBz6kCg9vHtQ7mLxD5a" },
  "models": null,
  "limits": [{ "type": "enqueued_batch_requests", "value": 500000 }]
}
```

The `group` object is on every entry and always has `type` and `id`, an opaque identifier prefixed with `rlg_`. The `models` field is a list on `model_group` entries and `null` on others, so the data class must allow both. The `limits` field is a list of `{type, value}` pairs: `type` names the limiter, such as `requests_per_minute`, `input_tokens_per_minute` or `output_tokens_per_minute`, and `value` is the configured limit. Reading entries requires Admin API credentials.